An Organization Admin who matched a customer against an older version of Anthropic's Enterprise Frontier Safeguards (EFS) eligibility list needs to change a default in the Claude Console, which starts with the newest version chosen. The admin picks the matched version under **Eligibility list version**. Marking itself starts on the User profiles page, either by following **Add user profile** or by opening a profile that already exists and switching on **EFS eligible**.